**I uploaded our response file an hour ago and the Safety Case hasn't closed. A teammate says theirs closed instantly. Did I break something?**

Not necessarily, since the two response routes in Enterprise Frontier Safeguards (beta) close a case differently. A response sent through the Safety Cases API closes the Safety Case at once, which may be what your teammate saw. A response file in your bucket closes the case when Anthropic reads it and finds it valid.

Watch for the close reason `responded`, which confirms that Anthropic received your response. If the case is still open a day after you wrote the file, start troubleshooting. Only a valid file counts, so compare yours with the rules for a valid file and confirm its path.